Anthropic's AI-native SDLC playbook (August 21, 2026) sets out how to measure its closing-the-loop play, in which Claude is invoked when a monitored metric breaches a control band and writes its diagnosis as `intent.md`, a structured document that restarts the pipeline at planning. The leading indicator is the time from band breach to an `intent.md` in the triage queue, set against the old time from incident to post-mortem action. The lagging indicators are the share of findings that become merged fixes and repeat incidents of the same class, which should fall as fixes add cases to the eval suite.